The owner of a landscaping company has little patience for long reports. She wants to know which few things could leave her short of cash this quarter, with the worst one first.

The cash-flow-snapshot skill, part of Anthropic's small-business plugin in the knowledge-work-plugins repository, has a step for this. Its 30/60/90-day forecast gives each window an expected, a low and a high estimate. In the risk-flagging step, the skill tells Claude to scan for conditions that push the low-band estimate negative or create a liquidity crunch, and to write a one-line flag for each risk found. The list is limited to the top 5 risks by severity, ordered with the largest dollar impact first. If her data shows eight risks, she sees the five that put the most money at stake.